Someone looking for lessons on BM25 lexical search, reranking results, contextual retrieval or a multi-search RAG pipeline (RAG stands for Retrieval Augmented Generation) will find them on Claude Academy. They come after earlier lessons on text chunking strategies, text embeddings, the full RAG flow and how to implement it. All of these make up the Retrieval Augmented Generation module in the course "Claude with Amazon Bedrock".